**Q: I'm the cloud admin, and someone assigned me "the EFS ticket." Which parts are actually mine?**

Your part of Enterprise Frontier Safeguards (EFS, in beta) on Claude Platform on AWS is running a setup file that comes from the Claude Console. That file creates the Amazon S3 bucket and a key, and it grants Anthropic access.

The remaining work belongs to two other roles. An Organization Admin works in the Claude Console to connect the bucket, turn on EFS workspace by workspace, and attach any key. After setup, your organization's reviewers handle the review of Safety Cases. If the ticket covers the whole rollout, bring in an Organization Admin and identify the reviewers.